Response times that fell from 30 minutes to seconds are one of the outcomes Anthropic reports in its case study of the customer service platform Intercom. Alongside that speed gain, the case study lists support in more than 45 languages and a tone of voice and answer length tailored to each business. The product credited with all three is Fin, the AI agent that Intercom runs on Claude.